# Code review: Claude Code configuration for a Jujutsu repository

This review covers a change to a team's Claude Code rules, skills and hooks. The team runs version 2.1.86.

**Comment 1: merge the duplicated rule files.** The change adds two rule files with identical text, one per file pattern. Version 2.1.84 (March 26, 2026) made the `paths:` frontmatter of rules and skills accept a YAML list of globs, so one file can cover both patterns:

```yaml
---
paths:
  - "src/**/*.ts"
  - "tests/**/*.ts"
---
```

**Comment 2: move the git check out of the hook script.** The hook script starts for each Bash call and exits early when the command is not git. Version 2.1.85 (March 26, 2026) added a conditional `if` field that filters when a hook runs, using permission rule syntax. Filtering there reduces process spawning overhead:

```json
"if": "Bash(git *)"
```

**Comment 3: shorten the skill description.** The new skill's description runs to about 400 characters. Version 2.1.86 (March 27, 2026) capped descriptions in the `/skills` listing at 250 characters to reduce context usage, so please bring it under that length. The skill's place in the menu follows its name, because the same release changed `/skills` to sort alphabetically.

**Comment 4: drop the instruction about `.jj`.** One rule tells Claude to keep Grep out of the `.jj` directory. Version 2.1.86 added `.jj` (Jujutsu) and `.sl` (Sapling) to the version-control directory exclusion lists, so Grep and file autocomplete no longer descend into that metadata.